**Am I right that the model checks Claude Code makes at launch on Bedrock now identify themselves as coming from Claude Code?**

Yes. Claude Code 2.1.285 changed the start-up model checks on Bedrock, Vertex and Mantle to identify themselves as Claude Code, like other Claude Code requests do. These are the model checks Claude Code performs when it starts on those providers. A related entry in the same 2.1.285 release improved those Bedrock, Vertex and Mantle checks to send the same User-Agent, x-app and session ID headers as regular requests.